**Oops, people already signed in and I left automatic import off. Can I just turn it on now? And what if I change my mind afterwards?**

You can, though the **Automatically import earlier third-party sessions** switch in the Enterprise Admin Console is meant to be set before users sign in. If you turn it on later, each Claude Desktop device migrates the next time the app starts.

Watch for duplicates. Any scheduled task that a user made again in the meantime will appear twice. The earlier copy can arrive turned off, or both copies can run, so ask users to check their scheduled tasks.

Turning the switch off afterwards doesn't undo anything: devices that already migrated keep their items.